A community radio station keeps a PHP site for listeners and a Ruby app for volunteers who schedule shows. The webmaster wants episode summaries in both, billed through the station's Google Cloud account, and is writing down what to install.

Claude Models on Google Cloud (Anthropic managed) has a beta SDK client in each language. Each install adds a Google auth package beside the Anthropic SDK.

PHP uses `Anthropic\GoogleCloud\Client`:

```bash
composer require anthropic-ai/sdk google/auth
```

Ruby uses `Anthropic::GoogleCloudClient`:

```bash
gem install anthropic googleauth
```

The Google package is spelled `google/auth` in Composer and `googleauth` as a gem. Once installed, either client resolves Google credentials and builds the base URL from the project, location, and workspace ID. Both apps can read their target from `ANTHROPIC_GOOGLE_CLOUD_PROJECT` and `ANTHROPIC_GOOGLE_CLOUD_WORKSPACE_ID`.